**Is `cma` in the dispatcher commands a fixed namespace?**

*I copied the pre-swap shutdown for a self-hosted Claude Managed Agents restore on Kubernetes, but our environments use other namespaces.*

Replace it. Whatever follows `-n` should be the environment's own namespace, and you run the full set once for each environment:

```bash
kubectl -n cma scale deployment cma-dispatcher --replicas=0
kubectl -n cma wait --for=delete pod -l anthropic.com/role=dispatcher \
  --field-selector=status.phase=Running --timeout=2m
kubectl -n cma delete pod -l anthropic.com/role=sandbox
```

The first command scales the dispatcher, the component that manages sandboxes, down to zero. The second waits as long as 2 minutes for running dispatcher pods to be deleted, and the third ends the sandbox pods. Cover every environment before stopping the servers and renaming the databases.